**Disk space for updating the Claude Desktop offline package on Linux**

An update of the offline Linux package of Claude Desktop on third-party (3P) calls for 6 GB of free disk space on each device. Whether the app is running matters afterward. If Claude Desktop is open while the update takes place, about 2.5 GB of that space remains in use, and it stays in use until the app restarts.